**`inference_data_privacy.human_review` in the Admin API**

`inference_data_privacy.human_review` controls Anthropic Human Review for a workspace. Enterprise Frontier Safeguards (EFS, in beta) needs that review off, and attaching a customer-owned bucket through the Admin API doesn't turn it off by itself. Set the field to type `disabled` as well, as in this Python value for the workspace update:

```python
inference_data_privacy={
    "safeguards_storage": {
        "type": "external",
        "external_storage_id": "estrg_01SDCCSbTxrXDpWc1phhtcfK",
    },
    "human_review": {"type": "disabled"},
}
```

Your own team then reviews the workspace's Safety Cases.